# Checklist: putting commerce-agents behind an in-house gateway

An in-house gateway is one of the platforms that Anthropic's Claude Commerce Agents repository (`commerce-agents`) can target in place of its default, the Anthropic API. Each runtime path is redirected in one place.

- **Messages API runtimes.** These are supported. Give the agent `AsyncAnthropic(base_url=..., auth_token=...)` as `client=`.
- **Agent SDK runtimes.** These are supported as well. Put `ANTHROPIC_BASE_URL` in `options.env`.
- **Managed Agents.** This path reaches a gateway through a pass-through proxy for the deploy script and session endpoints. Set `ANTHROPIC_API_URL` for the deploy script.
- **Model ids.** Gateways use the same ids as the Anthropic API, so the repository defaults carry over: `claude-sonnet-5-5` for the shopping `model`, `claude-opus-5-5` for the merchant `model`, and `claude-haiku-4-5-20251001` for `memory_model`. This contrasts with GCP Vertex AI, where that dated snapshot is written `claude-haiku-4-5@20251001`, and with Microsoft Foundry, where the default deployment name is the dateless `claude-haiku-4-5`.
- **Merchant analysis.** For a merchant deployment with `enable_analysis` on, hosted code execution is not available through a gateway. `MerchantBackend.execute_analysis_query` is available, because it runs in the deployer's infrastructure and returns an ordinary tool result on any platform. The retail example already uses the query method, and it mounts the code execution sandbox only when `MERCHANT_ANALYSIS_CODE_EXECUTION=1` is set.